A junior developer at a marketing agency is writing a script that reads the Claude Tag configuration of one Slack workspace. She has a spreadsheet with workspace names and assorted identifiers, and she is unsure which value belongs at the end of the URL.

Get Slack Workspace, a beta endpoint of the Claude API at `GET /v1/organizations/claude_tag/slack_workspaces/{id}`, takes one path parameter, `id`. It is a string holding the workspace's identifier, and that identifier always starts with `slws_`. The prefix gives her a quick check: a spreadsheet value that does not begin with `slws_`, such as a human-readable workspace name, is not the identifier this path expects. Her script can test for the prefix before building the request URL and flag any row that lacks it.